Before approving a new add-on for his team, a software lead wants the exact names of the operations that Claude could perform on alert endpoints, so he can note them in an internal setup guide.

The add-on is Vybit Notifications, the Claude marketplace plugin that integrates Claude with the Vybit notification platform. In Vybit, a notification endpoint is called a vybit, and the plugin lists these six tools for vybits:

```
vybit_list
vybit_get
vybit_create
vybit_update
vybit_delete
vybit_trigger
```

They correspond to the plugin's described ability to create and manage vybits and to trigger push notifications with custom sounds. The listing gives the tool names without parameters, so his guide can record the six identifiers exactly as written: lowercase, singular `vybit`, followed by an underscore and a verb.